Support tickets at an online language school describe odd behavior: a student whose connection drops and returns gets logged as attending twice, and students held before class begins confuse the app's status display. The developer, Mei, needs a rule for handling these changes.

Step 4 of the Zoom plugin's Meeting SDK Web Client View preflight runbook, found in Anthropic's knowledge-work-plugins repository, covers event and state handling with three checks. Meeting and session state changes should be correlated with participant identity and role. Reconnect and waiting-room transitions should be handled explicitly. Callback, promise and event handlers should be idempotent, meaning that running one again has no additional effect, "to avoid duplicate actions."

For Mei, that means tying each state change to a specific student or teacher, writing explicit branches for reconnects and the waiting room, and making the attendance handler safe to run twice.